`Anthropic.Bedrock`, `Anthropic.Vertex`, `Anthropic.Foundry`, `Anthropic.Aws`, `Anthropic.GoogleCloud`, and `Anthropic.Mcp` are the Claude C# packages other than the main `Anthropic` package. They leave the MIT License for the Apache License, Version 2.0, in their own 1.0.0 releases. The relicensing is part of the move to Claude API version `2026-10-21` and needs no code changes.